A data cleanup agent at a grocery delivery company has been flagged by risk detection in Claude Managed Agents. The administrator wants to freeze it for an hour and assumes everything will be exactly as it was when he switches it back on.

**Pause agent** is the control that stops a flagged agent, but it does more than freeze it. A pause has three effects:

- All of the agent's running sessions stop.
- New sessions are blocked.
- The sandboxes of all its sessions end.

The third effect lasts: resuming the agent doesn't bring the sandboxes back. It also reaches all of the agent's sessions, running or not. The administrator should weigh that loss before confirming the pause, since his assumption of an unchanged return doesn't hold for sandboxes.